**Support desk entry: a customer can't get linked through Linked billing (Claude Platform OAuth, beta)**

Linked billing lets an app bill Claude API requests to a customer's own Claude organization. It is prerelease software, its behavior can change during the beta, and it might not be suitable for production use. These are complaints a support team may hear during linking.

**"Which button is the Claude one?"**
Its name is "Link your Claude organization". If the product shows a different label or styling, engineers can compare it with the HTML, CSS, colors, and logo that Anthropic documents for the Linked billing button.

**"My company isn't on the Select an organization screen."**
The approval page on `auth.claude.com` takes whichever Claude account is signed in to the browser and offers that account's organizations and no others. Ask which account the person is signed in with.

**"I can't approve the app."**
Approving requires the Admin or Billing role in the organization that is being linked.

**"I approved, but no email came."**
The linking email depends on the code exchange. Anthropic sends it when the app's back end exchanges the code after approval. None goes out if the back end never exchanges the code, or if the customer approves again while still linked. Some organizations receive no emails at all, and sending and delivery aren't guaranteed, so a missing email doesn't show that linking failed.

**"The colleague who approved has left."**
Nothing needs redoing. The connection belongs to the whole Claude organization and stays in place after the approver leaves.